**PostHog plugin: optional session capture**

The PostHog plugin for Claude Code does more than bring PostHog data into the coding tool. It can also capture Claude Code sessions to PostHog LLM Analytics, where LLM stands for large language model. Its listing in the Claude plugin marketplace describes this capture as optional, a feature offered alongside access to analytics, feature flags, experiments, error tracking and insights.